When a cache-refresh call to the Claude API is rejected, inspect the body that was replayed. Explicit `thinking.type: "enabled"`, structured outputs, and a forced tool choice each block it, and workloads that depend on any of them should pay for the 1-hour prompt cache duration instead of refreshing the 5-minute one. A top-level `compaction` parameter blocks it as well, which rules out reusing a request from compaction on demand. All four are restrictions on `max_tokens: 0` requests. Adaptive thinking, the default on Claude Fable 5.2 and Claude Fable 5.1, is permitted.